Claude Tag support for Slack Connect channels, which are Slack channels shared with another organization, was released in beta on October 14, 2026. Its entry in Anthropic's Claude changelog lists two account types, Team and Enterprise. The same entry gives Slack as the surface and files the release under the department "IT and admins".